The capture bar appears while a user records a skill in Cowork in Claude for Mac, a feature of the Pro, Max, Ultra, and Team plans. It shows that recording is in progress and counts the steps captured. A recording can run for about 10 minutes, and the bar displays a countdown when about a minute is left. At zero, recording stops and everything captured so far is sent to Claude, the same as clicking "Done."